"Learn to work agentically" is a section of AI Fluency for Scientists (beta) on Claude Academy. It explains that in a chat the user directs every step, so the AI saves time only while the user is there. The section shows how to hand over a whole workflow and how to know whether the result can be trusted. Learners finish with a tested skill that does part of their work the way they would, and an agent that reports on their field every week.